Claude-specific thinking settings have no named slot in the OpenAI SDK, so Python code using Anthropic's OpenAI SDK compatibility layer sends them as an additional field in the request body. Below, `client` is an `OpenAI` client whose base URL is `https://api.anthropic.com/v1/`, and the model is Claude Sonnet 4.6, which thinks only when asked:

```python
response = client.chat.completions.create(
    model="claude-sonnet-4-6",
    messages=[{"role": "user", "content": "Plan a three-day train trip."}],
    extra_body={"thinking": {"type": "enabled", "budget_tokens": 2000}},
)
```

The argument that carries the `thinking` object is `extra_body`. Claude 5 and later models and Claude Mythos Preview need no such field.